# Code review: a team's Claude Code settings file

**Pull request:** add `.claude/settings.json`. The author plans to add OpenTelemetry exporter variables to the same file next.

```jsonc
{
  // shared rules
  "permissions": {
    "allow": ["Bash(npm run *)"],
    "ask": ["Bash(git push *)"],
    "deny": ["Read(./.env)", "Read(./.env.*)", "Read(./secrets/**)"]
  },
  "hooks": {
    "PreToolUse": [
      {
        "matcher": "Bash",
        "hooks": [
          {
            "type": "command",
            "command": "\"${CLAUDE_PROJECT_DIR}\"/.claude/hooks/block-rm.sh"
          }
        ]
      }
    ]
  },
  "plansDirectory": "./plans"
}
```

**Blocking: remove `// shared rules`.** Claude Code doesn't accept comments in a settings file. It has to be plain, valid JSON.

**Permissions: fine, with limits.** These rules run npm scripts without asking, confirm before git pushes, and deny reads of env files and the secrets folder. The allow rule starts working only after each person trusts this folder itself. Rules match the command and path as written, so `git -C . push` isn't caught by `Bash(git push *)`. A `Read` deny rule also has gaps: some Bash commands, such as `grep -r` run from the directory holding the file, can still read it.

**Hook: include the script.** This `PreToolUse` entry runs `.claude/hooks/block-rm.sh` from the repository before every Bash tool call, and the script can block the call. Please commit that script too.

**`plansDirectory`: approved.** The value `./plans` keeps plan files inside the repository.

**The telemetry follow-up won't work here.** In a repository's settings files, Claude Code ignores the OpenTelemetry exporter variables, except for some values that turn telemetry off. Use the organization's managed settings or each person's `~/.claude/settings.json`.